**The repository-level fix that can loosen company rules**

Wei wants old approvals to stop counting when a push adds an edit to `REVIEW.md`, and plans to add the rule to his own repository. His company already shares review rules across GitHub through a Claude Approvals organization policy, the `.claude/approvals.yml` kept in a config repository such as `claude-config`.

That changes where the rule goes. Added to a repository's policy file, it can replace a stricter organization rule: with the default `nested: overwrite`, a repository rule with a `verdict` that applies to a file is used in place of the organization's. Wei should add it to the organization policy, without the `reuse` key, with `nested: inherit` and `org:` patterns:

```yaml
# in claude-config's .claude/approvals.yml, under rules
  - purpose: "Earlier approvals stop counting when a push changes REVIEW.md."
    paths: ["org:*/REVIEW.md"]
    nested: inherit
    verdict: { claude: comments, seats: 1 }
```

It works once that policy is enforced.